# Worked example: pointing Claude Desktop at a Salesforce sandbox

Priya wants to try Claude Desktop against her company's Salesforce sandbox. Her company delivers Claude Desktop's managed configuration through a bootstrap server, and the Salesforce plugin marketplace is already in it.

**In the sandbox.** All org preparation takes place in the sandbox org. The Salesforce admin opens the Headless Toolkit App and registers Claude Desktop as an agent, choosing the kind that runs on each user's local machine and not the kind hosted on a provider's server. In **Redirect URL** the admin types `http://localhost:53280/callback`. The admin sends Priya the agent's Consumer Key and activates the **Salesforce** MCP server.

**The production entry as a starting point.** For MDM or a bootstrap server, the server is described by an entry in `managedMcpServers`:

```json
{
  "name": "salesforce",
  "transport": "http",
  "url": "https://api.salesforce.com/platform/mcp/v1/platform/headless",
  "oauth": {
    "clientId": "YOUR_CONSUMER_KEY",
    "authorizationServer": ["https://login.salesforce.com"],
    "callbackHost": "localhost"
  }
}
```

**The sandbox version.** Priya changes the URL to the sandbox path, which has `sandbox` after `v1`, and sets the authorization server to the sandbox's login URL:

```json
{
  "name": "salesforce",
  "transport": "http",
  "url": "https://api.salesforce.com/platform/mcp/v1/sandbox/platform/headless",
  "oauth": {
    "clientId": "YOUR_CONSUMER_KEY",
    "authorizationServer": ["https://test.salesforce.com"],
    "callbackHost": "localhost"
  }
}
```

She puts the sandbox agent's Consumer Key in place of `YOUR_CONSUMER_KEY`. The name, transport and callback host keep their production values.